`PutObject` and `CompleteMultipartUpload` are the events to match in an Amazon EventBridge rule once AWS CloudTrail data events are on for `review-cases/` and `review-notices/`. The rule alerts you to Safety Case files (investigation requests) and Safety Notice files in an Amazon S3 Case bucket for Enterprise Frontier Safeguards (beta). Alternatively, a recurring job can list both prefixes with `ListObjectsV2`, compare the result with the previous run and alert on new objects. Anthropic doesn't recommend changing the bucket's own notification settings for this.